Sending a customer's browser off to approve a Linked billing (beta) app means putting the app's client ID into the redirect. Exposing it there is expected, since the ID is public. It is the `clid_`-prefixed value displayed at the top of the app's Claude Console page. The same ID goes on all other requests to that destination too, which is Anthropic's authorization server for Claude Platform OAuth, `auth.claude.com`.